Ingrid copied her Go function for saying yes to a higher Claude spending cap, renamed it to handle the "no" case, and hit a type mismatch on the return value. She had assumed that both decisions come back in the same form.

In the Anthropic Go SDK they do not. A spend limit increase request is turned down with `client.Organization.SpendLimits.IncreaseRequests.Deny`, which takes a context, the request ID and an `anthropic.OrganizationSpendLimitIncreaseRequestDenyParams` body, and sends POST `/v1/organizations/spend_limit_increase_requests/{spend_limit_increase_request_id}/deny`. `Deny` returns `*anthropic.SpendLimitIncreaseRequest`. `Approve` is the one with its own response type, `*anthropic.OrganizationSpendLimitIncreaseRequestApproveResponse`. Ingrid's fix is to change the copied function's return type and to pass the deny params.

```go
// body is an anthropic.OrganizationSpendLimitIncreaseRequestDenyParams
req, err := client.Organization.SpendLimits.IncreaseRequests.Deny(ctx, spendLimitIncreaseRequestID, body)
// req is an *anthropic.SpendLimitIncreaseRequest
```